**Q: If I run a Claude for Manufacturing report that touches two of our plants, does it just use the default plant's settings?**

It shouldn't. The plugin's config profile tells skills to ask which site is meant when a run spans more than one site, rather than resolving to the default. For any site-scoped value, a skill must look in that site's block first and only then fall back to the shared values in the top-level block.

The site structure exists to prevent one specific failure, which is one plant's shift boundary being silently applied to another. In the profile's example, Fairview's production day starts at 07:00 and Brantford's at 06:00, so borrowing the default site's boundary would give Brantford the wrong one.